Whose Zoom account an app works with helps decide its OAuth flow. If the product is a SaaS app that other Zoom users will use, the grant type is `authorization_code` and the flow is User OAuth. If the job is backend automation on the developer's own account, the grant type is `account_credentials` and the flow is S2S (Server-to-Server) OAuth. Both pairings appear in the decision matrix of the OAuth guide in the partner-built Zoom plugin for Claude, found in the anthropics/knowledge-work-plugins repository.